`allowed_callers` is a field that every version of the Claude API web search tool accepts. It decides whether Claude invokes search directly or from code execution. The second route is dynamic filtering, where Claude writes and runs code that trims results before they enter the context window, available with Claude 4.6 and later models and Claude Mythos Preview. From `web_search_20260209` onward the default is `["code_execution_20260120"]` rather than `["direct"]`. This definition overrides that default:

```json
{
  "type": "web_search_20260209",
  "name": "web_search",
  "allowed_callers": ["direct"]
}
```